**I've operated EFS on Claude Platform and assume the process carries over unchanged to our Bedrock reseller offering. Any surprises?**

It doesn't carry over unchanged. Anthropic's general Enterprise Frontier Safeguards (EFS) guidance describes Claude Platform, so a platform serving its own customers through Amazon Bedrock has to adjust it in four areas:

- **Workspaces:** A workspace with EFS on corresponds to the end customer's Bedrock project. A workspace without EFS corresponds to sending requests without a project.
- **Storage:** It is set up through AWS.
- **Getting Safety Cases:** These reports of possible misuse, raised by automated review, come only as files.
- **Alerts:** S3 event notifications tell you about new Safety Cases.

Apply these substitutions whenever a Claude Platform EFS instruction mentions one of those topics.